A Python weather lookup that forces its tool on Claude Opus 5 looks like this:

```python
client.messages.create(
    model="claude-opus-5",
    max_tokens=1024,
    tools=tools,
    tool_choice={"type": "tool", "name": "get_weather"},
    messages=[{"role": "user", "content": "What is the weather in Paris?"}],
)
```

Claude Opus 5.6 rejects the forced call. With `model="claude-opus-5-6"`, the message becomes "What is the weather in Paris? Use the get_weather tool.", the choice becomes `tool_choice={"type": "auto"}`, and the tools become `tools=[{**tool, "strict": True} for tool in tools]`. That last expression makes every tool strict, which is too broad unless each one is a custom tool with an `input_schema` inside the JSON Schema limitations.